**Q: I had Opus 4.1 pinned in Claude Code on the first-party API. Am I right that version 2.1.68 switched me to a different model without my doing anything?**

Yes, that is correct. Claude Code 2.1.68 removed both Opus 4 and Opus 4.1 from Claude Code on the first-party API. Users who had either of those two models pinned were automatically moved to Opus 4.6, so no manual change was needed. The changelog entry for 2.1.68 scopes the removal to Claude Code on the first-party API. If Opus 4.1 was your pinned model there, Opus 4.6 is the model that replaced it.